**Listing an internationalized domain for a Managed Agents web tool**

A site whose name has non-ASCII characters must be converted to Punycode, the `xn--` form, before Claude Managed Agents (beta header `managed-agents-2026-04-01`) accepts it in a web tool's domain list. Hostnames there are limited to dots, underscores, hyphens, digits and ASCII letters, and each must name a registrable domain or one of its subdomains. One trailing slash does no harm: `example.com/` is treated as `example.com`. The lists that follow this format are `allowed_domains` and `blocked_domains` on `web_search` and `web_fetch`.